The `ads` component is one part of Ads by Markifact, a Claude plugin made by Markifact. Its job is to run paid ads across platforms through Markifact. Among its intended uses are reports and audits, which may cover a single ad platform or several. Examples named in its description are Google Ads, Meta Ads, TikTok Ads, LinkedIn Ads and Microsoft Ads.